A property listing site turns landlords' free-form ads into database rows. Its developer currently strips out stray fields after each Claude reply and wants the shape fixed up front.

Claude structured outputs take a JSON Schema for this. All basic types work: object, array, string, integer, number, boolean and null. A schema can also use `required`, `pattern`, `default` on any supported type, and `$ref`, `$defs` and `definitions` for reusable parts.

```json
{
  "type": "object",
  "properties": {
    "bedrooms": { "type": "integer" },
    "furnished": { "type": "boolean", "default": false }
  },
  "required": ["bedrooms", "furnished"],
  "additionalProperties": false
}
```

Objects must set `additionalProperties` to `false`, and any other value returns a 400 error. That setting also ends the cleanup step, because Claude can only return the keys that the schema lists.